**Claude Code configuration in a Claude Tag session**

A repository's Claude Code configuration is the set of instruction files and skills that Claude Tag picks up after cloning a granted GitHub repository into a session. It loads on the turn following the completed clone, and nobody has to prompt for it. The loaded paths are:

```text
CLAUDE.md            project context
.claude/CLAUDE.md    project context
.claude/rules/*.md   project context
.claude/skills/      skills Claude can use in the session
```

The first three entries give Claude project context, and the skills directory supplies skills for that session.